A user-role event does double duty in Claude Managed Agents on Claude Platform on AWS: any such event sent to a session reauthenticates it. Reauthentication matters because a session on this platform may run autonomously, receiving no user events, for up to 6 hours. Once that period has passed, the session cannot continue until it is reauthenticated. This rule is one of the differences from first-party Claude Managed Agents.